**Q: Should my database reference Managed Agents memories on Bedrock by path or by ID? We reorganize paths fairly often.**

Use the ID. In the beta Managed Agents memory store API on Amazon Bedrock, a memory is a text document at a path inside a memory store, and you retrieve, update or delete it by passing its ID, which looks like `mem_...`. That ID stays the same when the memory's path changes.

Suppose you rename a memory from `/drafts/plan.md` to `/final/plan.md` with the `path` body parameter of the Update a Memory endpoint. A saved path would then be out of date, while a saved ID would still work as `memory_id` in this route:

```
POST /anthropic/v1/memory_stores/{memory_store_id}/memories/{memory_id}
```